**Q: We have a few conventions that only apply to our API folder. Do I really have to put them in CLAUDE.md and have Claude Code read them while it's fixing CSS?**

No. Claude Code supports rules scoped to one part of the codebase. Put them in a Markdown file under `.claude/rules/` and add a `paths:` filter to the frontmatter, so the file loads only when Claude is actually working in matching files. This one, saved as `.claude/rules/api.md`, loads for TypeScript files under `src/api/`:

```markdown
---
paths:
  - "src/api/**/*.ts"
---
- Validate request bodies with the zod schemas in src/api/schemas/, don't hand-roll checks
- Every new endpoint needs an entry in openapi.yaml, CI fails without it
```

`CLAUDE.md`, by contrast, is loaded into every session whether its lines are relevant or not.